Sofia, an IT coordinator at an architecture studio on Claude Enterprise, wants to change how a Plugin is installed for her colleagues. She sees an endpoint with "update" in its name and starts drafting a request to it.

It is the wrong place for that change. The Update Plugin endpoint of the Plugins API, `POST /v1/organizations/plugins/{plugin_id}`, changes which stored version of an organization-owned Plugin is served, and it does not write installation settings. Those settings are written at a separate path:

```
/v1/organizations/plugins/{plugin_id}/installation_settings/{target}
```

The distinction matters in practice, because calling Update Plugin with a `served_version_id` pins the served version, and pinning cannot currently be undone. Sofia should send her installation changes to the `installation_settings` path and reserve Update Plugin for switching versions.